Charts for a regional weather newsletter are produced by a Claude assistant that a Go service launches. The assistant has to install plotting libraries and talk to the newsroom's MCP server, which exposes rainfall readings, and the developer wants its network access restricted while still allowing those two things.

Claude Managed Agents handles this with limited networking on a cloud environment. In the Go SDK, the setting is the `Networking` field of `anthropic.BetaCloudConfigParams`, filled through its `OfLimited` variant:

```go
cloud := &anthropic.BetaCloudConfigParams{
    Networking: anthropic.BetaCloudConfigParamsNetworkingUnion{
        OfLimited: &anthropic.BetaLimitedNetworkParams{
            AllowPackageManagers: anthropic.Bool(true),
            AllowMCPServers:      anthropic.Bool(true),
        },
    },
}
```

`AllowPackageManagers` covers the library installs, and `AllowMCPServers` covers the rainfall server. Each value is wrapped in `anthropic.Bool`. The developer passes `cloud` as `OfCloud` in `anthropic.BetaEnvironmentNewParamsConfigUnion` when calling `client.Beta.Environments.New`.